**`client.user_profiles.create()` and timeouts**

In Anthropic's Python SDK, `client.user_profiles.create()` registers an end customer on the Claude API and returns the new user profile. The SDK can retry a request that times out, so a single call can leave two profiles behind. Store and send only the ID in the response:

```python
client = anthropic.Anthropic()

profile = client.user_profiles.create(
    access_type="passthrough",
    external_user_details={"reference_id": "cust-8f2a1c", "country": "US"},
)

print(profile.id)
```

The other user profile is harmless, and you can delete it.